Tenant emails pass through two steps in a property manager's maintenance system, and both compelled Claude to call a tool. The first tool never ran; its arguments were just a way to get unit, problem and urgency as JSON. The second, `book_plumber`, made a real appointment. On Claude Fable 5.1, both steps return a 400, because that model rejects `tool_choice` types `any` and `tool`.

The right replacement depends on why each call was forced. For the first step, the dummy tool goes away and the request uses structured outputs, the Claude API feature configured through `output_config.format`.

For the second, the tool has to be called, so the request sets `tool_choice` to `{"type": "auto"}` and the prompt says "Use the book_plumber tool for this job." A call is not guaranteed under `auto`, so the system checks for one and retries if it is missing.